# Configuration Review: A Third-Party Rollout of Claude Desktop v4.4212.0

An administrator submitted four proposals for a third-party (3P) deployment. All of them rely on changes that Claude Desktop v4.4212.0 made on 2026-10-29.

**Proposal 1: install the `sessionStatusLine` program in each user's home folder.**
*Rejected.* This setting displays one line above the message box in Cowork, Chat and Code, and the text comes from a program that the app runs. On macOS and Linux, only root may be able to write to the program and to every folder above it. On Windows, the program belongs in Program Files on the system drive.

**Proposal 2: point `sshClientPath` at a path beginning with `%LOCALAPPDATA%\` on Windows.**
*Needs a risk sign-off.* The beta setting accepts such a path when machine-wide policy (HKLM) sets it, `sshTransport: system-openssh` is in place, and Claude is not running as administrator. Anyone who swaps a program in that location can see SSH passwords and get around `sshHostAllowlist`.

**Proposal 3: use `builtinBrowserBlockedDomains` to stop sites from reaching local apps.**
*Will not work.* That setting can block devices on the network, not apps on the computer. In the built-in browser (`builtinBrowserEnabled`), the per-site "Local network access" setting asks the user whether to allow an https site on its first attempt to reach a local app or a network device.

**Proposal 4: turn on `skillScanningEnabled`.**
*Approved, noting its beta status.* Every skill that a user creates or uploads gets a security scan before use, and skills that fail are blocked.